When a Gradle-built Java application needs to send requests to Claude through the Claude API, one dependency line is enough to bring in the core client library. That line names three values separated by colons: the group, the artifact and the version, here 3.27.0.

```kotlin
implementation("com.anthropic:anthropic-java:3.27.0")
```

The package installed this way is the Anthropic Java SDK, whose artifact is called `anthropic-java`.